**The Claude API list as a baseline for two clouds**

The Claude API's Messages API list for adaptive thinking works as a reference for two other platforms. Remove Claude Mythos Preview from it and the result is exactly the set listed for Claude Models on Google Cloud (Google managed) and for Microsoft Foundry (hosted on Anthropic). Adaptive thinking is how Claude decides, separately for each request, whether to think and how much. The shortcut does not extend to Microsoft Foundry (hosted on Azure), whose list is shorter.